Nadia, a backend developer, is writing a dispatcher for the mouse and keyboard calls that come back from the Claude API. She wonders whether every action needs its own parser.

One parser can read the outer layer. In the Claude API beta Messages reference, the computer toolset's tool use blocks share one shape. That covers `BetaComputerDoubleClickToolUseBlock`, `BetaComputerHoldKeyToolUseBlock`, `BetaComputerKeyToolUseBlock` and `BetaComputerLeftClickDragToolUseBlock`, among others. Each has `type: "tool_use"`, an `id` string matching `^[a-zA-Z0-9_-]+$`, a `name` giving the action, `toolset_name: "computer"`, an `input` specific to that action, and an optional `caller`.

```json
{
  "type": "tool_use",
  "id": "call_1",
  "name": "key",
  "toolset_name": "computer",
  "input": {"text": "Return"}
}
```

Nadia checks `toolset_name`, switches on `name`, and hands `input` to the matching handler, because that is the part whose fields depend on the action.